**The jurisdiction footprint in the ip-legal cold-start interview**

The ip-legal plugin in the GitHub repository anthropics/claude-for-legal learns a user's intellectual property practice through a skill named cold-start-interview, which writes the answers into a practice profile at `~/.claude/plugins/config/claude-for-legal/ip-legal/CLAUDE.md`. Part 2 of the interview is titled "Jurisdiction footprint" and is allotted 1-2 minutes. It establishes three things: where the user's marks are registered, where their patents are granted and where they enforce.

Each subquestion comes with prompts. For marks, the interview names the US (USPTO), the EU (EUIPO), the UK (UKIPO), Madrid member states (and which ones), national filings elsewhere, and common-law rights only. For patents, it names the US, the EPO, PCT national phase countries and any specific jurisdictions that matter, with Germany, Japan and China as examples. For enforcement, it asks about US federal or state level, enforcement outside the US, and whether the user works through watch services or only reactively when something crosses their desk.

The skill tells Claude to put all three subquestions in one batch. A user who practices in just one area is to be asked only the relevant subquestion.

Three skills depend on the result: /clearance, /fto and /portfolio. The stated reason is that every clearance check and every freedom-to-operate (FTO) triage needs to know which jurisdictions matter, while the portfolio register tracks renewals in each one.

The answers are stored in two places in the practice profile. They go into the `## IP practice profile` section under `Registered in:`, and enforcement geography is noted in the `## Enforcement posture` section.